**Q: I'm adding another SSO connection to our Claude parent organization. The name is just an internal label, so I can type anything?**

Treat it as public-facing. On the **Identity providers** tab, select "Add identity provider" and enter a distinct name your users will recognize, such as "Microsoft Entra" or "SubsidiaryCo Okta". When users at a domain can choose between two or more identity providers, the sign-in page can show that name to anyone who knows the domain, even someone without an account. To rename it later, open the identity provider's page and select the pencil icon next to its name. Multiple identity providers are in beta for parent organizations enrolled in centralized management, on Enterprise plans and Claude Platform.